`agentpolicy promote` and `agentpolicy shrink` are commands the operator runs by hand in the openshell-policy reference (`anthropics/claude-quickstarts`). Each prints a proved change to a profile's starting grants as a diff, where a profile describes one kind of agent and its starting grants live in `policy.yaml`. Adding `--apply` writes the change. A second pair of operator commands, `agentpolicy stop` and `agentpolicy resume`, is the kill switch, used on demand. The reviewer's circuit breaker uses the same path as the kill switch.